**Tracing a failed activation back to location**

When activating an Amazon S3 bucket fails during setup of Enterprise Frontier Safeguards (EFS, in beta) customer-owned storage, one cause is location. A bucket registered as `us-east-1` but actually sitting in a different AWS region cannot be activated. Compare where the bucket lives with what was sent to the Claude Admin API at registration, and make sure that the region is among those Anthropic supports. The registered value is held in `provider_config.region`.